Web search activity is partly preserved in Claude Compliance API local session transcripts, the records of Claude Enterprise sessions on users' machines. The query survives in the tool call's `input`, and the answer's text is returned. The search results and the citation metadata are left out, with `truncated: true` set on the tool result block and on the cited `text` block. The code execution tool is handled similarly: the code in `input` is kept, and non-text output gives way to an `[N non-text item(s) not shown]` entry.